Whether the counts, streaks, and lists in a Claude-made iPhone or iPad widget survive depends on what the widget relies on. One with no connected app, no location use, and no content from a chat or scheduled task holds its entries until you return. One with any of those loses them. The event that triggers this is a switch to another account or organization, and it applies to custom widgets, a Claude app beta for Pro, Max, and Ultra.